Finding outliers and patterns in internal data is a job Jess Yan hands to an agent that queries the databases for her. Three things equip it: persistent database access, skills that explain the data schemas, and memory of prior runs, which lets it build on what it found before. Yan, product manager for Claude Managed Agents, built it on that product and lists it in "Product development in the agentic era" as her adoption analytics agent.